**Q: Work items began failing right after I hardened our sandbox image. My only change was mounting a read-only volume at `/mnt/memory/user-preferences` to guard a `read_only` store. Related?**

Yes, remove that mount. In Claude Managed Agents (beta) self-hosted sandboxes, the worker creates each memory store's directory itself when it claims a session, and it fails the work item if anything is already at that path. Mounting a volume places a directory there, which triggers the failure.

The store needs no such guard, since the worker uploads nothing from a store attached with `access: "read_only"`. To protect the local files as well, disable `bash` for the agent and give it no custom tools or MCP servers that write to the sandbox's filesystem.